**Q: I installed Claude Code with Homebrew and keep forgetting to upgrade it. Can it do that by itself?**

Yes, if you set the `CLAUDE_CODE_PACKAGE_MANAGER_AUTO_UPDATE` environment variable, which was added in Claude Code 2.1.129. When the variable is set on a Homebrew installation, Claude Code runs the upgrade command in the background and afterwards prompts you to restart. You no longer have to remember to run the upgrade yourself, though the restart is still presented to you as a prompt.

WinGet installations on Windows get the same behavior. Homebrew and WinGet are the two installation types the variable was introduced for.